**A subagent keeps running an old version after an apply**

You changed the researcher agent with the Anthropic Terraform provider, yet the agent that delegates to it still runs the earlier version. One cause is a literal `version` in the `predefined_agents` entry (under `subagents.enabled` or `workflows.enabled`), which pins the entry to exactly that version. For the list to be updated by each apply that changes the researcher, point the field at the `anthropic_beta_agent` resource's own `version` attribute:

```hcl
predefined_agents = [
  { agent = { id = anthropic_beta_agent.researcher.id, version = anthropic_beta_agent.researcher.version } },
]
```